**We've maintained our own agent harness for a while now. What's Anthropic's argument for handing that job to Claude Managed Agents?**

Anthropic's Applied AI team argues that for most organizations, maintaining a harness (the loop and scaffolding around the model) is overhead that doesn't differentiate the product. Harnesses have to be tuned for certain model behaviors, and primitives like compaction, tool execution and caching work differently on Claude than on other models. With Claude Managed Agents, the harness evolves alongside the model. The team says this lets builders focus on what will differentiate their agents: context management and domain expertise. Note that the claim covers most organizations, and the same team says building your own loop makes sense for agents that require full customization.